While building an internal dashboard from his organization's activity history, Tomás spots an identifier for a one-time credential hand-off link. He wonders whether anyone who reads that value on the dashboard could use it to redeem the link.

The value is `link_id` in the `ccr_agent_proxy_provisioning_link_generated` activity, returned by the Compliance API at `GET /v1/compliance/activities`. The activity records that an organization owner generated an agent proxy provisioning link, which lets a teammate without the owner role submit a credential into an agent proxy profile.

`link_id` is for correlation only. Redeeming the link requires an org-member session, so the identifier is not a bearer credential, meaning that holding it is not enough to redeem the link. Tomás can use it to join the generated event with the submitted, enabled, rejected or revoked provisioning events, which also carry `link_id`.